After ten rounds of tool calls, a `messages` array might hold ten copies of one reminder, each appended after that round's tool results. The model sees just the newest, because it alone comes after the last user message. The application leaves the other nine in place and does no cleanup. This is how the Claude Messages API treats `role: "system"` messages with `clear_at: "next_user_message"`, the turn-scoped kind, in beta with the header `mid-conversation-system-clear-at-2026-08-21`.